**Remote session transcripts in the Compliance API**

Remote session transcripts are the transcripts from Cowork in the cloud and from Claude Tag that are accessible through Anthropic's Compliance API. They have no default retention period. This sets them apart from local session transcripts, which come from sessions on users' machines and are stored for 6 years by default.